A PHP codebase that calls both older and current Claude models needs two extended thinking settings. The older models reason within a budget that the developer fixes, with a minimum of 1024 tokens and a value under `maxTokens`. Sonnet 4.6+, Opus 4.6+ and Fable / Mythos 5/5.1/5.2 should be left to decide dynamically when to think and how much. The Anthropic PHP SDK expresses the first as type `enabled` with `budgetTokens` and the second as type `adaptive`.

```php
$thinking = $isOlderModel
    ? ['type' => 'enabled', 'budgetTokens' => 8000] // with maxTokens: 16000
    : ['type' => 'adaptive'];
```